**Q: Is there something in Claude that gives me sources to check?**

Research mode in Claude does. It is the example of a tool with citations enabled in Claude Academy's AI Capabilities and Limitations course. Citations give you sources to compare against the specific facts that come back, such as names, figures and URLs. They are one of the product features meant to mitigate fabrication, which arises because generative AI writes word by word from what tends to follow what (Next Token Prediction). To see the effect yourself, the course suggests requesting five checkable specifics, scoring their accuracy out of five, then repeating the request in Research mode and scoring it again.